Sending a `settings.environment_id` that matches no Environment within the organization's reach makes the beta Claude Tag Set Up Slack Channel endpoint answer with HTTP 404. The value of `error.details.error_code` depends on how far the request got. If it had set the Slack channel up before the failure, the channel remains in place with no setting stored, and the code is `slack_channel_set_up_environment_not_found`. The code without that extra condition is `environment_not_found`.